Priya writes a weekly markets newsletter and drafts it in Claude. She keeps a separate window open for stock figures and wishes that a financial data provider's numbers were available in the same place where she writes.

The Claude marketplace lists a plugin called ORTEX for this kind of need. It is made by ORTEX, and it brings that company's proprietary stock and financial data inside Claude. The listing opens with the line "Better data. Better decisions." and presents short interest, meaning how heavily a stock is shorted, as the lead data.

Priya can find the plugin under three marketplace categories: Finance, APIs and Finances. Its page is at https://claude.com/marketplace/plugins/ortex, where an "Add to Claude" link opens in a new tab.